**Can a shared cache front the Access Transparency transparency log?**

A team that runs several verifiers against its Access Transparency transparency log (the beta, tamper-evident event record read through Anthropic's Compliance API) might want to route them all through one shared cache. That setup is ruled out: only the requesting client may cache what these endpoints return. Two response headers express the rule. One is `Vary: x-api-key`, which names the header that carries the Compliance Access Key, and the other is a `Cache-Control` value that contains `private` on every response.